**Q: Skeptic here. Did Anthropic throw out every bad run to get its Claude Opus 5.5 plus Claude Fable 5.1 advisor score?**

No. Two kinds of consultation failure came up on Anthropic's internal agentic-coding benchmark, and they were handled differently. The advisor, the second model that Claude Opus 5.5 consulted, was sometimes turned away under load; the 279 attempts where that happened were re-run. A consult could also time out, and those attempts were kept in the results, as they had been in the August 2026 runs.

The pairing ran September 19 to 20, 2026, with five attempts on each task. One of the 370 tasks failed its setup check, leaving 1,845 scored attempts. Both failures, a turned-away advisor and a timed-out consult, can happen when an agent uses an advisor.